**Surely the transcript has a usage field somewhere?**

*API responses taught me to expect token numbers next to model output. I can't find them, or response times, in our Cowork transcripts from the Compliance API.*

They aren't there. Compliance API session transcripts exclude token usage, cost, and latency, and that holds for local sessions on users' machines as well as remote sessions in the cloud. Transcripts are about content: prompts, assistant text, and tool calls with results. For token usage and cost, query the Claude Enterprise Analytics API instead. A spending dashboard should draw on that API, with transcripts reserved for seeing what was asked and answered.